No reply text, just a summary block: that is what a client receives when it asked the Claude Messages API to stop after summarizing and the token threshold was then reached. The request that produces this uses the beta `compact_20260112` edit (threshold compaction) with `pause_after_compaction` turned on. Such a message ordinarily reports `compaction` as its stop reason, while a summary that safeguards blocked is reported with `refusal`.